Sensitive content identified by a class, an ID or an attribute can be hidden from agents in the Zoom Cobrowse SDK by listing its CSS selectors when the instance is created. In the Zoom plugin's features reference, part of Anthropic's knowledge-work-plugins repository, `[data-private]` matches by attribute, `#credit-card-field` by ID and `.sensitive-data` by class. The list is passed to the `ZoomCobrowse` constructor as `masking: { selectors: [ ... ] }`.

```javascript
const cobrowse = new ZoomCobrowse({
  sdkKey: SDK_KEY,
  token: token,
  masking: {
    selectors: ['.sensitive-data', '#credit-card-field', '[data-private]']
  }
});
```